**What vision plus tool use returned for a sample nutrition label**

Two hundred calories, 15 grams of total fat, 30 milligrams of cholesterol, 30 grams of total carbohydrates and 5 grams of protein per serving were the values extracted from the sample label in the Claude Cookbook's vision-with-tools recipe, a Python example for the Claude API configured with `claude-opus-5-5`. They were printed in this form:

```
{'calories': 200, 'total_fat': 15, 'cholesterol': 30, 'total_carbs': 30, 'protein': 5}
```

The code printed this object as it came, with no further processing. It is the tool input, read from the response's `tool_use` block, for Claude's call to the custom tool `print_nutrition_info`.